A developer-experience engineer, Sofia, expects to refine her company's internal Q&A agent over many weeks. She doesn't want to reattach the list of services or retype her rules each time she comes back to adjust something.

In Claude Cowork, she can create a project from the agent's working folder. The working folder is the single folder holding the reference files for an "Ask the Company" agent, such as the service catalog export, team directory, glossary and onboarding doc, which Claude gets access to in the Claude desktop app. Making a project from it keeps the service catalog and the ground rules attached as the agent evolves. Sofia gathers the files into a folder such as `Platform / ask-company`, gives Claude access, and then creates the project from that same folder.